**Allow members to add previous Claude Science app work** is the setting in **Organization settings > Claude Science** that lets members bring work from the standalone Claude Science app into Claude and keep working on it. If an admin sees it, it should be on. A companion permission, **Add previous Claude Science app work**, may appear in **Organization settings > Roles** and must be turned on in the custom roles that need it. Organizations with HIPAA compliance enabled can't add work after March 31, 2027.